# Decision guide: restricting WebFetch in Claude Code

Claude Code looks things up on web pages with its WebFetch tool, and permission rules in `allow`, `ask` and `deny` control it.

**One site should be off limits.** Add a `WebFetch(domain:...)` rule to `deny`.

**You want to approve each fetch of a domain.** Put the rule in `ask`. This is the answer when no prompt appears, which happens for Claude Code's built-in set of preapproved documentation domains and in `auto` and `bypassPermissions` modes. The `ask` rule requires the prompt regardless. Sandboxed Bash commands don't receive the preapproved set.

```json
{
  "permissions": {
    "deny": ["WebFetch(domain:example.com)"],
    "ask": ["WebFetch(domain:example.org)"]
  }
}
```

**WebFetch should be off entirely.** Add `WebFetch` to `deny`, or set `CLAUDE_CODE_DISABLE_WEB_FETCH` to `1`.

**You need to block the network, not only the tool.** These rules aren't enough by themselves. Outside the sandbox, Claude can reach any URL with `curl`, `wget` or similar tools whenever Bash is allowed.

**You're allowing some sites and want a narrow grant.** `WebFetch(domain:example.com)` permits one domain and `WebFetch(domain:*.example.com)` its subdomains, while `WebFetch` or `WebFetch(domain:*)` permits every site. A `domain:` allow rule extends to sandboxed Bash commands too, unless a setting like the managed `allowManagedDomainsOnly` key has sandboxing disregard it.

**The rule should cover the whole organization.** Place it in managed settings. Where `allowManagedPermissionRulesOnly` is set, Claude Code ignores rules in a user's own settings file for `WebFetch` calls, so users need an administrator to add theirs to managed settings.